Reading the list before resending is the recovery rule when a change to a Bundle's repositories or plugins fails with status `503` in the Claude Tag API, a beta open only to Claude Enterprise organizations. The fresh read shows what was actually kept. If something is still missing, send the change again with waits that grow exponentially between attempts, and stop after a limited number of tries. An endless retry loop doesn't suit this error, since the underlying cause isn't always temporary.